**How big is the pool of people and companies that the Unify plugin for Claude searches?**

Unify's listing in the Claude marketplace states that it searches 1.1B+ people and 65M+ companies across 40+ data providers. Spelled out, that is 1.1 billion or more people and 65 million or more companies. The count of 40+ also appears in the plugin's tagline, "Find, enrich, and sequence prospects from 40+ data sources." These figures are the listing's own claims about Unify's coverage, and each one is written with a plus sign, which marks it as a lower bound and not an exact total.